**Windows PowerShell 5.1 and BOM-less `.ps1` files**

Windows PowerShell 5.1, described in the anthropics/financial-services CLAUDE.md as still the default shell on managed Windows, does not read a `.ps1` file as UTF-8 when the file has no BOM (byte order mark). It decodes the file with the machine's ANSI code page instead. An em dash or curly quote then becomes mojibake, meaning garbled characters, which can contain a literal `"`. That character terminates a string and makes the whole script fail to parse.